**Published chat artifacts for signed-in viewers**

A published chat artifact, which is a legacy Claude artifact made public with "Publish," offers more to people who are signed in on Free, Pro, Max, or Ultra plans. Besides viewing and using it, they can copy it and save it. When those viewers use features of the artifact that rely on Claude, the usage counts toward their own usage limits.